Who edits the agent, and who runs it? At a dental-supply wholesaler, the order-entry web service does both, and the team wants a clearer boundary. Claude Managed Agents has a recommended split with two named halves.

The control plane covers creating and updating agents and environments. The `ant` CLI owns it: the definitions are version-controlled files, synced with `ant apply`. The data plane covers running sessions, and application code owns it by using the stored agent ID. The split works because agents are persistent and are referenced by ID.

For the wholesaler, the TypeScript web service shrinks to session calls:

```typescript
const session = await client.beta.sessions.create({
  agent: storedAgentId,
  environment_id: storedEnvironmentId,
  async_tools: { type: "enabled" },
});
```

A change to the agent's `model`, `system` or `tools` goes into the file and through `ant apply`. Creating agents in code is reserved for when programmatic provisioning is required.